**Q: I finished the SRE agent breakout, but it was all mock data. Where can I see a similar agent connected to something real?**

Go to the `observability_agent` example in the `anthropics/claude-cookbooks` repository. It lives at `claude_agent_sdk/observability_agent` and has real GitHub integration:

```text
https://github.com/anthropics/claude-cookbooks/tree/main/claude_agent_sdk/observability_agent
```

It is the recommended next step after the SRE agent breakout of `agent-sdk-workshop`. That breakout investigates a checkout alert using mock service status, alerts, metrics, runbooks and post-mortems, while the cookbook example integrates with GitHub for real. Note that the example is in the cookbooks repository, separate from the workshop repository.